To be helpful, an engineer at a genealogy site appended "tokens left" to every message his harness sends the agent. Since then, very long sessions that merge family trees sometimes finish with shortened work or a proposal to start fresh.

Claude Fable 5 can occasionally trim its work, suggest a new session, or offer to summarize and hand off in very long sessions. The most frequent trigger is a remaining-token countdown shown to the model by the harness, the code that runs the agent loop. The preferred fix is to avoid showing explicit context-budget counts where possible, so the engineer should remove the line.

When a harness has to display the count, a reassurance helps:

```text
You have ample context remaining. Do not stop, summarize, or suggest a new session on account of context limits. Continue the work.
```